A material contracts schedule can go wrong by omitting a contract or by listing one that does not belong. It supports a representation (rep) in the purchase agreement and is "not a data dump," so it must hold every contract that met a prong of the agreement's Material Contract definition and none that failed to meet one. These two tests, called completeness and no over-disclosure, are part of the pre-delivery cross-check in the `material-contract-schedule` skill of the corporate-legal plugin in anthropics/claude-for-legal.